One path, /v1/organizations/workspaces/{workspace_id}/service_accounts, serves both for listing a workspace's service accounts and for adding one. In the Anthropic Go SDK (anthropic-sdk-go), the GET form takes the workspace ID and an `anthropic.OrganizationWorkspaceServiceAccountListParams` query, produces a `*pagination.PageCursor[anthropic.ServiceAccountWorkspaceMember]`, and is named `client.Organization.Workspaces.ServiceAccounts.List`. The POST form takes the workspace ID and an `anthropic.OrganizationWorkspaceServiceAccountAddParams` body, produces a single `*anthropic.ServiceAccountWorkspaceMember`, and is named `client.Organization.Workspaces.ServiceAccounts.Add`.

```go
accounts, err := client.Organization.Workspaces.ServiceAccounts.List(ctx, workspaceID, query)
added, err := client.Organization.Workspaces.ServiceAccounts.Add(ctx, workspaceID, body)
```